**Do customers have to re-authorize every time my product calls Claude on their dime?**

No. With Linked billing, each customer links their Claude organization to your app one time, and after that you pick the payer on each Claude API request. The app in question is an OAuth app that you register for your product, because Linked billing is a feature of Claude Platform OAuth.

Plan around the status of that service. Claude Platform OAuth is a Beta Service: prerelease software provided under your agreement with Anthropic (the Commercial Terms of Service, for example) and the Service Specific Terms. Its endpoints, parameters, and behavior can change while the beta runs, and it might not be suitable for production use.